**Slack plugin, Claude Code CLI. Install commands?**

Clone the plugin's repository to your machine, move into the folder, and start Claude Code with that folder as the plugin directory:

```bash
git clone https://github.com/slackapi/slack-mcp-plugin.git
cd slack-mcp-plugin
claude --plugin-dir ./
```

The clone URL points to `slackapi/slack-mcp-plugin`, although these instructions appear in the Slack plugin's README under `partner-built/slack` in Anthropic's knowledge-work-plugins repository. Your Slack workspace admin must have approved MCP integration before you can use the plugin.